# Worked example: reading a PluginShare response

An administrator of a Claude Enterprise organization asks the Claude Plugins API for the shares of a member-owned Plugin with `GET /v1/organizations/plugins/{plugin_id}/shares` and receives this 200 response:

```json
{
  "data": [
    {
      "granted_at": "2026-03-14T09:26:53.589793Z",
      "plugin_id": "plugin_01JyHfbRkZvD1gW7oTqXc3Ne",
      "target": {
        "type": "organization"
      },
      "type": "plugin_share"
    }
  ],
  "next_page": "page_MjAyNi0wOS0xNlQxNDowNTowOVo"
}
```

The body has two parts. `data` is an array of PluginShare objects, and `next_page` is the token for the following page. Four fields make up each PluginShare: `type`, which is always `plugin_share`; `plugin_id`; `granted_at`, a date-time; and `target`.

**Who is it shared with?** The `target` has `type: "organization"`, meaning every member of the organization. A share with an RBAC Group would show `type: "rbac_group"` and an `rbac_group_id`. A share with a single person would show `type: "organization_member"` and that member's User ID in `user_id`.

**Who gave it?** None of the four fields names a giver. Each share that this endpoint lists was given by the Plugin's `owner`.

**When was it given?** The timestamp reads 14 March 2026, and it has two possible meanings. It is either the time the share was given or, if the share's role was later changed in claude.ai, the time of that change, since a role change re-grants the share.

**Can the administrator revoke it through the API?** No. Shares are read-only in the Plugins API, and giving or withdrawing one is something members do in claude.ai.